The reference implementation of SEP-932, the Specification Enhancement Proposal (SEP) on Model Context Protocol (MCP) governance created on 2025-07-08, pointed to pull request #931 and consisted of two documentation files. The first, `/docs/community/governance.mdx`, held the full governance documentation. The second, `/docs/community/sep-guidelines.mdx`, held the guidelines for the SEP process, which manages protocol changes. These paths are the ones recorded in SEP-932, a historical record that does not reflect later changes.